On-call staff at a telecom carrier want a small Python command that shows two things during troubleshooting: a Slack channel's stored on/off value for Claude and its workspace's instructions.

The Claude Tag API serves both reads. It is in beta (header `experimental-claude-tag-2026-10-21`) and available to Claude Enterprise organizations only. With the Enterprise Admin API key in `ANTHROPIC_API_KEY`, the Python SDK code is:

```python
client = anthropic.Anthropic()

channel = client.beta.organization.claude_tag.slack_channels.retrieve(
    "slch_011CZkZmRt4vNq8sHbYw2KdX"
)
workspace = client.beta.organization.claude_tag.slack_workspaces.retrieve(
    "slws_011CZkZnWa7xPc3uJfZe5LgT"
)

print(channel.settings.enabled)
print(workspace.settings.instructions)
```

Both calls take Claude Tag's own IDs, `slch_` for a channel and `slws_` for a workspace, which come from filtering a list request by Slack's IDs. The channel call sends no `include_inherited`, so it returns stored values, and an inherited setting is `null` in the JSON.